`user-profiles-billing-2026-10-01` is the beta header that a customer-billed Claude API request needs in Linked billing. It travels with two other pieces: the `anthropic-user-profile-id` header, naming the profile that holds the customer's connection, and this `billing_policy` value in the body:

```json
{"type": "billing_policy", "bill_to": "user_profile"}
```

Check the profile ID on every request. If it belongs to a different linked customer, Anthropic bills that customer's organization and reports no error.